Mariam administers her company's Claude Enterprise organization. After a reorganization, the team once called "Platform Devs" became "Engineering", and the access group still carries the old label. She was about to build a replacement group from scratch just to fix the wording.

The Claude API has a direct way to do this: the Update RBAC Group endpoint, which changes the name of an existing RBAC Group. It is a POST request to this path:

```
POST /v1/organizations/rbac_groups/{rbac_group_id}
```

Mariam puts the group's ID in place of `{rbac_group_id}` and sends the new name in the JSON body. Two conditions apply. The RBAC Groups API is available to Claude Enterprise organizations only, and groups provisioned by an identity provider, marked with source type `"scim"`, cannot be modified via the API. If her group is one of those, this endpoint will not rename it.